A laptop left on a train is no reason to take an employee's seat away. What a Claude Enterprise administrator needs then, or during a security incident or an account investigation, is to end the member's sign-ins on all browsers and devices while they remain in the organization with the same role. It is not a lockout: a fresh sign-in is possible immediately. The Admin API provides this in beta, for keys with `write:members`, as `POST /v1/organizations/users/{user_id}/sign_out`.